Mods for Claude Code were already able to change what Claude Code does before desktop theming arrived. Anthropic's changelog post "Theme Claude Code on desktop" reported that their reach had been extended: a mod can now also alter the appearance of the Code tab in the Claude desktop app, in addition to changing behavior.